**Q: I'm wrapping a native C++ library for C#. How do I keep native types out of my managed headers, and stop the garbage collector from removing objects my native code still holds?**

The `video-sdk/windows` skill in the partner-built Zoom plugin for Claude lists C++/CLI wrapper patterns that it says apply to any native library exposed to .NET, not only the Zoom Video SDK for Windows. Two of them fit here. `void*` pointers hide native types from managed headers. `gcroot<T^>` prevents the garbage collector from collecting managed references held in native code, and the skill uses it for native-to-managed callbacks. Both belong to an 8-pattern guide in `examples/dotnet-winforms/README.md`.